**Surely the Claude API refuses images that are too big for the model unless I switch on auto-shrinking?** *I've been hunting for the flag that enables it.*

It works the other way round. Automatic resizing is what you get without asking. An image block in a Messages request can carry a `transformations` object, and its `oversized_image` key takes one of two values, `"downsize"` or `"error"`. Omitting the field is the same as writing `"downsize"`, so Claude scales the image down to the model's resolution limits. Rejection of an image that would be resized is the opt-in, set on the block with `"transformations": { "oversized_image": "error" }`. The API's hard limits, such as 8,000 px on the longest side, are separate and reject an image under either value.